A sequential workflow, as Anthropic describes it in its article on agent workflow patterns, executes tasks in a predetermined order. Agents at each stage process inputs, make decisions, make tool calls as needed, and pass their results to the next stage. The pattern addresses tasks with dependencies, where step B needs step A's output. Its tradeoff is added latency, since each step waits for the previous one, and its benefit is that accuracy can improve when each agent focuses on one thing.